**`%~1` and `%~2` in a Windows batch credential helper**

`%~1`, `%~2` and so on read an argument with its surrounding quotes removed. A `.cmd` or `.bat` credential helper (the script that prints the inference token for Claude Desktop on 3P) needs them, because on Windows it receives every argument wrapped in double quotes. With the setting below, `%~1` yields `--environment` and `%~2` yields `production`.

```json
{ "inferenceCredentialHelperArgs": ["--environment", "production"] }
```

Helpers that are `.ps1` or `.exe` files, and helpers on macOS and Linux, get each value as written.